**Choosing a Claude model for very long batch outputs**

*Generating book-length drafts offline. The newest Sonnet must have the highest output ceiling, so I'll use 5.6?*

Newer does not mean longer in this case. The stated max output of Claude Sonnet 5.6 is 128K tokens, and it is absent from the list of models that support up to 300k output tokens. That larger limit is a beta on the Message Batches API, enabled with the `output-300k-2026-03-24` beta header.

The supported models are:

- Claude Opus 5.5, Opus 5, Opus 4.8, Opus 4.7 and Opus 4.6
- Claude Sonnet 5.5, Sonnet 5 and Sonnet 4.6
- Claude Haiku 5.5

If a single draft must exceed 128K tokens, pick one of those models, send the work as a batch and include the header.